Noor builds booking software for music teachers. She wants her code to react when a lesson's video call begins and when it ends, and she needs a way to shut the call down from code.

The Zoom Video SDK UI Toolkit, a prebuilt web video interface, has a method for each need, as shown in the `ui-toolkit/web` skill of the partner-built Zoom plugin (anthropics/knowledge-work-plugins repository). `uitoolkit.onSessionJoined(callback)` reacts to a session being joined, and `uitoolkit.onSessionClosed(callback)` reacts to a session being closed. The skill's examples register both after calling `joinSession`:

```javascript
uitoolkit.joinSession(container, config);

uitoolkit.onSessionJoined(() => {
  console.log("Session joined");
});

uitoolkit.onSessionClosed(() => {
  console.log("Session closed");
});
```

To close a session, Noor calls `closeSession` with the container element. The skill's React example does this during cleanup with `uitoolkitRef.current.closeSession(containerRef.current)`, inside a try/catch.